Math Olympiad, the plugin for IMO, Putnam and USAMO problems in the Claude marketplace on claude.com, states a preference in its listing: "Calibrated abstention over bluffing." Abstention here means declining to give an answer, and bluffing means presenting an answer with more confidence than it deserves. The listing says the plugin favors the first over the second.